**Design note: rolling out an organization-wide tool restriction to Claude Desktop**

*Goal.* Restrict a built-in tool for everyone who uses Claude Desktop through our Claude apps gateway, and get the change applied promptly.

*Where the restriction goes.* We put it in the `desktop` block of the `match: {}` base policy in `gateway.yaml`. When `disabledBuiltinTools` is set in both the base and a role policy, the gateway uses the union of the two lists. When `builtinToolPolicy` is set in both, a tool that the base sets to something other than `allow` keeps that value even if the role policy says `allow`. A role policy can't loosen either one.

*When it arrives.* Claude Desktop gets its configuration from the gateway's bootstrap response, which it fetches at startup, so most settings apply at the next start after we redeploy. An open app looks for a changed response every 10 minutes by default, and only a few settings apply without a restart. For the others, such as `skillCreationEnabled`, the user sees a **Relaunch Claude Desktop** card in the sidebar and stays on the previous configuration until restarting. By default, a restart dialog follows after 24 hours, and the app restarts itself after 2 minutes of inactivity.

*Shortening the wait.* We set this key in the same block:

```yaml
managed:
  policies:
    - match: {}
      desktop:
        relaunchEnforcementHours: 0
```

A value of `0` shows the restart dialog as soon as Claude Desktop finds the change.

*Prerequisites.* `relaunchEnforcementHours` needs Claude Code v2.1.260 or later on the gateway server and Claude Desktop 1.40609.0 or later on members' machines.